`claude mcp add-json` adds a Model Context Protocol (MCP) server to Claude Code from a JSON config. For pre-configured OAuth credentials, it takes the client ID and callback port inside an `oauth` object, as `clientId` and `callbackPort`. The secret is handled apart from the JSON: pass `--client-secret` as a separate flag.

```bash
claude mcp add-json my-server \
  '{"type":"http","url":"https://mcp.example.com/mcp","oauth":{"clientId":"your-client-id","callbackPort":8080}}' \
  --client-secret
```

If you registered a redirect URI, `callbackPort` should be the port in it.